When Claude writes code or issues shell commands during a Claude Cowork task, they execute on Anthropic's servers in an environment kept apart from your machine and network. This safeguard is called session isolation. Don't treat it as a cap on Claude's reach: whatever access you have granted still lets Claude read and act to the same extent. What the isolation shields is your computer.